The Claude Tag workspace resource in Terraform wants an `slws_` ID, yet you may have only the ID that Slack uses. Listing is one thing the provider offers: `anthropic_beta_claude_tag_slack_workspaces` covers workspaces that are set up, and `anthropic_beta_claude_tag_slack_channels` covers the channels set up in one workspace. For a direct lookup from Slack's IDs, use the single-item data source `anthropic_beta_claude_tag_slack_workspace`, or `anthropic_beta_claude_tag_slack_channel` for an `slch_` channel ID, with the `find_one_by` argument. Claude Tag's API is in beta for Claude Enterprise organizations only.